**Q: Managed Agents session failing with `mcp_egress_blocked_error`. Networking is `limited`. What's missing?**

Check whether the environment sets `allow_mcp_servers: true`, because leaving it out produces that error. Under `networking.type: limited`, Claude Managed Agents has two separate controls. `allowed_hosts` gates what shell commands in the sandbox can reach. `allow_mcp_servers: true` is a separate opt-in for the platform's own connection to the MCP servers that the agent declares.

Anthropic's Sentry triage quickstart, in the claude-quickstarts repository, relies on that split. Its environment opts in to MCP servers and keeps `allowed_hosts: []`. As a result `bash` has no network access, and Sentry is reachable only through the MCP tools.